**Case comparison: one deployment on AWS, one on Azure**

A company runs two self-hosted Claude Managed Agents deployments, one in each cloud, and both send vault credential secrets to the local secret manager. The settings look alike, and the access models don't.

The AWS deployment names a region:

```yaml
secret_store:
  type: aws_secrets_manager
  region: us-east-1
  prefix: cma-server/prod/
```

The Azure deployment names a key vault by URL:

```yaml
secret_store:
  type: azure_key_vault
  vault_url: https://my-vault.vault.azure.net
  prefix: cma-server-prod--
```

Both blocks carry `type` and `prefix`, as every `secret_store` block does. The remaining line is specific to the provider; Google Cloud would use `project` with the project ID rather than its number, and HashiCorp Vault would use `address`. The example prefixes also differ in style: `cma-server/prod/` for AWS and HashiCorp Vault, `cma-server-prod--` for Azure and Google Cloud.

In each cloud the server gets a single identity, and the release archive's `iam/` directory supplies a file for each secret manager.

On AWS, that identity is confined to the prefix. The team replaces the placeholders in `aws-secrets-manager-policy.json` and attaches the policy to the identity that the server runs as. The server authenticates to AWS the way it does for inference.

On Azure, a role applies to an entire key vault and can't be narrowed to a prefix. The team therefore creates a key vault for this deployment alone, with Azure role-based access control. It replaces `SUBSCRIPTION_ID` in `azure-key-vault-role.json`, builds a custom role from it, and assigns the role on that key vault to the server's identity, which authenticates with Microsoft Entra ID. A `cma-server validate-store` run against the key vault comes before any reliance on it.